`billing_policy` can be left out of a call to `/v1/messages` or `/v1/chat/completions` that authenticates with a customer's OAuth access token from Claude Platform Linked billing (beta). So can the `anthropic-user-profile-id` header, because on those two endpoints the token alone bills the customer. Beyond them, the token is accepted only on `/v1/messages/count_tokens` and the Models endpoints.